**The dangerous-`rm` safety prompt in Claude Code**

The dangerous-`rm` safety prompt in Claude Code was extended in version 2.1.261, released on September 4, 2026. It began catching two more forms of the command. One is `rm -rf` run on positional parameters. The other is `rm -rf` placed inside double-quoted `sh -c` scripts. These were added to the cases that the prompt already caught.